Embeddings from Voyage's `voyage-2` model have 1024 dimensions, and that number determines how the vector index is configured in the Claude Cookbook's February 2024 notebook on retrieval-augmented generation with Claude and Pinecone. The value 1024 is passed as the `dimension` argument when the Python code creates the index, named `amazon-products`, with dot product as its metric. The call is `create_index` on the Pinecone client `pc`, with `spec` carrying the cloud provider and region:

```python
index_name = "amazon-products"
pc.create_index(index_name, dimension=1024, metric="dotproduct", spec=spec)
```